Kenji, a mobile developer, uses several plugin catalogs in Claude Code. One of them came preloaded in his employer's container, and refreshing it by name fails. To avoid that failure he wrote a shell script that lists every other catalog by hand and refreshes them one at a time.

The script is unnecessary. Claude Code calls these catalogs marketplaces, and a bulk `marketplace update` already does what Kenji wants: it skips a seed-managed marketplace and updates the others. A marketplace is seed-managed when an operator pre-populated it through `CLAUDE_CODE_PLUGIN_SEED_DIR`, and Claude Code regards it as read-only.

The error `Marketplace '<name>' is seed-managed (<dir>)` is what `claude plugin marketplace update <name>` returns when he names that marketplace. The bulk update leaves its content unchanged, so only the seed image's maintainer can bring him a newer version.